When the person who created an Enterprise Admin API key leaves or moves to another role, the key's ability to replace the Claude Enterprise IP allowlist (Admin API, beta) doesn't end. Controlling it is up to you: hold it in a secrets manager while it's needed and delete it once it's unused. A tool that merely reads the ranges should have `read:ip_allowlist`. The scope that outlasts the creator's role and can overwrite the list is `write:ip_allowlist`.